Weekly specials at a grocery delivery startup go stale after seven days, and the developer has been sketching a table to track how old each uploaded flyer text is.

The Files API on Claude Platform lets the upload itself carry a lifetime. In the Anthropic PHP SDK (0.43.0 or later, no beta header), `expiresInSeconds` on `$client->files->upload()` sets when the file expires. It takes a whole number of seconds between 3,600 (1 hour) and 7,776,000 (90 days), and the clock starts at the upload. Seven days is 604,800 seconds:

```php
use Anthropic\Core\FileParam;

$flyer = $client->files->upload(
    file: FileParam::fromString($content, 'specials.txt', contentType: 'text/plain'),
    expiresInSeconds: 604800,
);
```

The value can't be changed later, so a promotion that may run longer needs the longer figure at upload time. A message that references the flyer after it expires fails. Expiry is also not a guaranteed-deletion control.